Anthropic recommends that teams limit an intruder's blast radius by authenticating and authorizing every request between services as if it came from the internet. As set out in Michael Moore's December 2026 article "Seven security projects for defenders to start now," services should be isolated by workload identity with network segmentation as a backstop, and egress should be denied by default so that a compromised host has few places to send data. Agents that a team deploys should be held to the same standard, with their own identities, narrow permissions and a sandbox.